Claude watermark detection checks text for the watermark that supported Claude models embed, and it is in private preview. Eligible organizations can use it, such as regulators, law enforcement, media, fact-checkers, independent researchers, educational organizations, and EU civil society groups. Select enterprises that need to check marks on their own Claude outputs to meet EU AI Act obligations also have access. Anthropic plans to widen access to the detection API over time, and the Claude Watermark Detector Access Request Form is where interest can be registered.